"Limit of 2 certificates reached" appears in claude.ai when a Claude Enterprise MCP tunnel is at its maximum of 2 certificate authorities (CAs). The same limit can instead surface as a setup failure. What counts toward it is each CA certificate that hasn't been revoked, and that includes CA certificates whose expiry date has already passed.